A supervising analyst reviewing an earnings report in Word wants to check a figure against the filing, but the footnote holds a long web address that does nothing when clicked. The report template of the earnings-analysis skill (earnings-reviewer plugin, Anthropic's financial-services repository) rules that out. All URLs in the Word report must be clickable hyperlinks, and plain text URLs are never allowed.

A compliant link is blue, underlined text that opens on Ctrl+Click. Its display text is meaningful, not the raw URL, so the reader sees a name such as "10-Q" or "earnings release" and the address sits behind it. Every source citation should have a clickable link where applicable. To fix the footnote, the author replaces the pasted address with the document's name and attaches the URL to those words as a hyperlink.